Phase 2 (Pilot) of Anthropic's Claude adoption roadmap for financial firms is the stage at which champions, the teams chosen to try Claude, run real workflows with real data. They measure success against criteria defined upfront. Time saved is a common metric, tracked as the team's cycle time on the pilot job before and after Claude. A second criterion is how often a user keeps Claude's draft without a meaningful rewrite.